A consultant helping a car-rental client slim down its router and subagents wondered whether he had to design the planning documents and file formats himself.

The single-agent-loop skill in Anthropic's single-agent-loop-kit comes with templates in its `templates/` folder, each tied to a step of the process:

- Step 0, the audit, uses `inventory.tsv` and `PLAN.md`.
- Step 3, folding a subagent, uses `skill-template.md` and `skill_loader.py`.
- Steps 3 and 4 both use `tool_spec.md`.
- Step 4, keeping a subagent and calling it as a tool, uses `subagent_response.schema.json`.
- Step 5, upkeep, uses `CONTRIBUTING-skills.md`.

The folder sits in the skill's own folder, next to `SKILL.md`. The kit is a reference implementation that is not maintained and does not accept contributions.